**Posting a confirmation after each new host rule**

A university housing office's bot should announce what was permitted whenever a developer opens a host to Claude. The developer wonders whether a second lookup is needed for the details.

It isn't. Creating a domain entry (a Bundle's allow or block rule for hosts) with the Claude Tag API, a beta for Claude Enterprise organizations only, returns the entry with defaults filled in. An allow entry sent with hosts only comes back like this:

```json
{
  "type": "bundle_domain",
  "id": "apr_01Tk7mWb4XcQ9dF2yLs8Vn3e",
  "bundle_id": "capp_011CZkZjLP1cWxj5EtMmdgbq",
  "match": {
    "hosts": ["status.example.com"],
    "ports": [443],
    "methods": ["GET", "HEAD", "OPTIONS"],
    "path_patterns": null,
    "condition": null
  },
  "action": { "type": "allow" },
  "read_only": false,
  "created_at": "2026-12-16T10:12:45Z",
  "updated_at": "2026-12-16T10:12:45Z"
}
```

The bot can quote `match` for the coverage, `created_at` for the time, and the `apr_` ID for later reference.